**`session.thread_status_idle` with `retries_exhausted`**

`session.thread_status_idle` is an idle event tied to a particular thread in Claude Managed Agents (beta). When an idle thread's latest such event has `retries_exhausted`, a client reconnecting to an async-tools session leaves that thread's calls unanswered. The server closes them when the thread next runs. To tell which thread the event belongs to, read `session_thread_id`. Its name is `sessionThreadId` in Java, `sessionThreadID` in PHP, and `SessionThreadID` in C# and Go.